A logistics company has decided that its Claude traffic will run through its AWS account. Rafael has a working request aimed at `https://api.anthropic.com/v1/messages` and fears he must rewrite the whole JSON body.

On Amazon Bedrock, the Claude Messages API is called at a different URL, which includes the AWS region:

```
https://bedrock-mantle.$AWS_REGION.api.aws/anthropic/v1/messages
```

The model ID also changes. It takes an `anthropic.` prefix, so `claude-opus-5-5` becomes `anthropic.claude-opus-5-5`:

```json
{
  "max_tokens": 1024,
  "messages": [{"content": "Hello, world", "role": "user"}],
  "model": "anthropic.claude-opus-5-5",
  "stream": false
}
```

The rest of the API reference's example body, including `system`, `thinking` and `tools`, is the same on Bedrock as on the Claude API. Outside the body, Rafael must switch authentication from the Anthropic API key to AWS SigV4 request signing. Claude Platform on AWS is a separate option with its own URL, and its example keeps the unprefixed `claude-opus-5-5`.